The general counsel of a manufacturing company has her own way of running reviews and a long list of existing systems. She asks her team how an AI tool could fit that setup without forcing everyone into a generic process.

Anthropic describes three building blocks in its article "Claude for the legal industry." First, MCP connectors bring legal work into Claude, meaning the documents, communications and records tied to specific matters. Second, practice-area plugins package the tasks that lawyers run most often. Third, because both connectors and plugins are built on open protocols, firms and in-house teams can customize Claude to match the way they actually practice.

The third block answers her concern most directly. Anthropic's starting point is that legal work runs on a specific technology stack, including contract lifecycle systems, research platforms, document management, e-discovery, data rooms and firm-specific precedents.